# Auto memory in Claude Code

Every Claude Code session starts with a fresh context window. Auto memory is the feature that lets Claude build up knowledge across sessions without the user writing anything: Claude keeps notes for itself as it works.

**Kinds of notes.** Each memory file records its kind in a `type` field in the file's frontmatter.

| `type` | What it holds |
| :- | :- |
| `user` | Your role, expertise, and working preferences |
| `feedback` | Corrections you give and approaches you confirm |
| `project` | Ongoing work, deadlines, and decisions that can't be derived from the code or git history |
| `reference` | Where to find information outside the project, such as an issue tracker or dashboard |

**What is left out.** Auto memory skips whatever the codebase itself reveals, including architecture, file paths, and debugging fixes. It also skips anything already stated in `CLAUDE.md` files, the instruction files that people write. A session may end with nothing saved, because the test is whether the information would be useful in a future conversation.

**How notes are organized.** The memory directory holds one topic file per memory, with names like `user_role.md` and `feedback_testing.md`, plus `MEMORY.md`. That file is an index with one line per memory, and it loads at session start. Claude reads and writes in the directory throughout a session and relies on the index to track what is stored where.

**When it is active.** Local sessions have auto memory on by default. A session in a self-hosted environment has it off by default, unless it is a Claude Tag session. The toggle in `/memory` switches it and saves `autoMemoryEnabled` to user settings at `~/.claude/settings.json`.